Some default cutoffs depend on the owner's own goals, such as the 6-month runway that counts as green or the monthly revenue target behind pipeline coverage. So that the owner learns these need tuning, a note should appear at the top of the very first pulse report. In the business-pulse skill of Anthropic's Small Business plugin, that note is triggered by thresholds marked `# TODO: confirm with owner` in `thresholds.md`; the pipeline line uses the wording `# TODO: confirm target with owner`.